**Rules for a `fallbacks` entry**

An entry in the `fallbacks` list names a model that server-side fallback (beta, Claude Messages API) runs after a refusal. The named model has to be among the permitted fallback models of the requested model. An entry may also change settings for its own attempt, with `max_tokens` as one such setting. This list, in Python syntax, accompanies a request to `claude-opus-5-5`:

```python
fallbacks=[
    {"model": "claude-opus-5"},
    {"model": "claude-opus-4-8"},
]
```